`mcpFileMentionsEnabled` and `builtinBrowserDataImportEnabled` are the two MDM (mobile device management) keys that Claude Desktop added in v20.12914.0 (2026-12-31). Both are booleans. `mcpFileMentionsEnabled` lets members add files with @, and `builtinBrowserDataImportEnabled` controls importing cookies from other browsers. In JSON for local-file or bootstrap remote configuration, the names are shorter and nested:

```json
{
  "mcp": {
    "fileMentionsEnabled": "<boolean>"
  },
  "builtinBrowser": {
    "dataImportEnabled": "<boolean>"
  }
}
```